**Reaching Postgres and MySQL databases from Claude**

Nadia is a backend developer at a small logistics company. Some of her team's data is in Postgres and some is in MySQL, all of it on PlanetScale, and she is tired of copying database details into her conversations with Claude by hand. She wants to know whether Claude can be connected to those databases.

The PlanetScale connector is meant for this. It is listed in the Claude marketplace, where its one-line description reads "Authenticated access to your Postgres and MySQL DB's". That covers both database engines that her team uses, and the access is authenticated.

To set it up, Nadia goes to the listing at claude.com/marketplace/plugins/planetscale-connector and selects "Add to Claude", a link that opens in a new tab.